**A runner that exits with a base directory error**

```
cannot create or write to base directory
```

This message comes from a Claude Code self-hosted runner that stopped during startup, before registering, because it failed to create or write to its base directory. Self-hosted environments, in public beta for Team and Enterprise plans, run cloud sessions on such runners inside your network. The usual default location is `/workspace`, which a root runner can create itself. A runner with a non-root user needs preparation: make the directory ahead of time and hand ownership to that user. The alternative is to select a directory that the user owns already, using `--base-dir`.